Mei built a packing checklist for event crews that shows up inside Claude. A crew lead ticks off a dozen items, the checklist later loads again, and every box is empty. Mei had been holding the ticked items in a JavaScript variable on the page.

The checklist is an MCP App, an interactive interface within Claude's conversation, and this behavior is expected. When an MCP App loads again, it starts from its HTML. Anything the app needs to keep has to be stored on the developer's server.

Mei can still handle the ticking inside the app, since selections and actions such as "Mark complete" or "Save" are direct UI actions that belong there. The change is where the result lives: she records each completed item on her server, so that a freshly loaded copy of the app has saved state to show and does not depend on the earlier page's memory.